**Five subtasks, five verifications, one string**

When the orchestrator queues five subtasks in Anthropic's orchestration mode example (Claude API, Python SDK, `claude-opus-5-6`), five results are gathered first and five verification prompts follow on the same thread pool, with at most `MAX_CONCURRENT` subagents in flight. Each finding is then printed next to the verdict on it, numbered from 1, so the main model can judge how far to trust it. The extra conversations raise token usage. This two-wave routine is `run_workflow`, the handler for the custom Workflow tool.

```python
joined = "\n\n".join(
    f"""[agent {index + 1}: {task}]
{result}

[verify {index + 1}]
{verdict}"""
    for index, (task, result, verdict) in enumerate(
        zip(subtasks, results, verdicts)
    )
)
```